The repository condition is part of the trust configuration, the cloud-side setup that makes your cloud account trust a workflow's OpenID Connect (OIDC) token. For Claude Code GitHub Actions running through Amazon Bedrock, Google Cloud's Agent Platform, or Microsoft Foundry, this condition should match your repository exactly. Checking that match is one of the steps to take when a run fails with an authentication error.